**`billing:attribution offline_access` and the new connection ID**

`billing:attribution offline_access` is the pair of scopes to request when a customer who is already linked through Linked billing (beta) should give the app a refresh token. First turn on **Offline access** on the app's **Permissions** tab in the Claude Console. Then have the customer approve again, which is the same approval as the first time, with the existing user profile and without unlinking. The code exchange that follows returns a new connection ID, and it must replace the one in storage.